**I row on a Concept2 and sleep on an Eight Sleep. Does athletedata have tools for those? And can Claude take a workout back off my watch?**

The tool list on athletedata's Claude marketplace listing has entries for each of these. Rowing is covered by `concept2_get_result`, `concept2_get_results` and `concept2_get_strokes`, and sleep by `eight_sleep_get_sleep`. For removing a session, the plugin has `delete_workout_from_watch`. The same list also shows `garmin_get_activities` for Garmin activities, `apple_calendar_get_events` for Apple Calendar events, and `athletedata_subscription_status`, whose name refers to the status of an athletedata subscription.